**"Choosing the right model": the three things it evaluates**

"Choosing the right model", at platform.claude.com/docs/en/about-claude/models/choosing-a-model, helps a developer evaluate the Claude model family on capability, speed and cost. Among the newest models in Anthropic's cost measurements, the order from lowest to highest cost and capability is Claude Haiku 5.5, Claude Sonnet 5.5, Claude Opus 5.5 and Claude Fable 5.2. Speed is the third dimension that the guide weighs alongside those two.